**Checking that bubblewrap is new enough for Claude Science**

A successful package install doesn't prove that a Linux system meets the sandbox requirement of the closed Claude Science desktop app. Ubuntu 22.04's repositories offer a bubblewrap that is too old, while Ubuntu 24.04's is sufficient. To confirm version 0.8.0 or later before the app is started, use:

```bash
/usr/bin/bwrap --version
```

The packages to install are `curl`, `bubblewrap` and `socat`. Fedora and RHEL get them with `sudo dnf install -y curl bubblewrap socat`, Arch with `sudo pacman -S curl bubblewrap socat`, and Debian or Ubuntu with `sudo apt-get update && sudo apt-get install -y curl bubblewrap socat`.